**I've been poking around the anthropics/claude-cookbooks repo on GitHub and I want examples for Anthropic's hosted agent runtime. Am I right that they live in the `managed_agents` folder?**

Yes. The `managed_agents` folder of the anthropics/claude-cookbooks repository holds the Claude Managed Agents cookbooks, which are tutorials that show the product end to end. Claude Managed Agents is Anthropic's hosted runtime for stateful, tool-using agents. The folder includes applied cookbooks, such as `data_analyst_agent.ipynb`, `slack_data_bot.ipynb` and `sre_incident_responder.ipynb`, and guided tutorials that teach the Managed Agents API surface through realistic workflows, such as `CMA_iterate_fix_failing_tests.ipynb`.